A missing site permission, a disabled extension, or a JavaScript-heavy site that hasn't fully loaded yet can each leave Claude unable to see the current page in the browser. People who hit this with the Claude in Chrome extension should reload the page, make sure the extension is switched on, check the permission for that particular site, and give script-heavy sites a moment to load.